**How a program office sets up and watches AI spending in Claude for Government**

These steps follow the billing features that Anthropic described on July 7, 2026, when Claude Code and Claude Cowork entered public beta in Claude for Government Desktop.

1. **Request access.** A new customer asks for access at claude.com/solutions/government. Anthropic remains the contracted and billing party, so an agency doesn't need a separate cloud-provider relationship to get started.

2. **Choose a seat structure.** To tie AI spend to appropriated funds, a program office has two options. It can use standard seats, or it can define its own seat tiers, each a class of seat with spend and model limits.

3. **Purchase usage.** Usage is bought in fixed increments, and a hard not-to-exceed cap applies.

4. **Set the limits for each tier.** Administrators can use SCIM group mappings for this. SCIM (System for Cross-domain Identity Management) is a standard for provisioning users and groups. Through the mappings, a specific seat tier can be given three kinds of setting: rate limits, dollar caps and allowed models.

5. **Track consumption.** The admin console shows usage per user and per model.

6. **Watch for alerts.** Burndown alerts are automatic, and they warn administrators before the balance runs low.